The `/comps` command in Anthropic's anthropics/financial-services repository includes a table of industry-specific metrics to add to a comparable company analysis. For Software/SaaS it lists ARR (annual recurring revenue), Net Dollar Retention and Rule of 40. Retail companies get same-store sales and inventory turns. For Financials, the additions are ROE (return on equity), ROA (return on assets) and Efficiency Ratio. These come on top of the standard operating and valuation metrics.